# Loading Blast Radius: one session or a user install

Blast Radius is a Claude Code mod, meaning a plugin with a hooks module, that holds risky shell commands until the user presses Proceed or Cancel. It can be loaded in two ways, and both begin in the mods folder of the claude-code-playground repository:

```bash
git clone https://github.com/anthropics/claude-code-playground.git
cd claude-code-playground/claude-code/mods
claude plugin validate ./blast-radius
```

The last line checks the plugin before use.

**For a single session,** pass the plugin's folder when starting Claude Code:

```bash
claude --plugin-dir ./blast-radius
```

**For an install,** register the current folder as a local marketplace, named `claude-code-playground-mods`, and install the mod from it at user scope:

```bash
claude plugin marketplace add ./
claude plugin install blast-radius@claude-code-playground-mods --scope user
```

An installed copy is removed with the matching command:

```bash
claude plugin uninstall blast-radius@claude-code-playground-mods --scope user
```

Whichever route you take, the stated requirement is Claude Code 2.1.287 or later, the versions in which mods load by default. Two earlier version numbers appear in the README as history: building and testing took place on 2.1.280, and `claude plugin validate` passes on 2.1.285. Neither of those replaces the 2.1.287 requirement.

The terms of use are also the same on both routes. Blast Radius is shared as-is as part of claude-code-playground, it is not an official Anthropic product, and its README implies no support or maintenance.